Nadia manages a small venture fund and has started using Claude for drafting and analysis. She wondered whether she could simply ask questions about her fund's books instead of clicking through dashboards.

The Claude marketplace has a plugin meant for her job. The AngelList plugin, listed at claude.com/marketplace/plugins/angellist, is built on AngelList MCP and is aimed at fund managers. Its tagline states the idea in one line: "Turn your fund into something you can talk to." The listing says that AngelList MCP "puts your entire fund at the other end of a prompt."

To try it, Nadia opens the AngelList listing and uses its "Add to Claude" link, which opens in a new tab.